**Tool use, extended thinking and the context window**

Tool use and extended thinking are two Claude Platform capabilities with different jobs. Tool use gives Claude reach, and extended thinking lets Claude reason through hard problems. Two kinds of limits surround them. The context window bounds what Claude can see, while tools and permissions decide what Claude can do. The Claude Platform 101 course covers these limits as first principles, ahead of its later techniques.